**The `update-runtime-env` Makefile target**

`update-runtime-env` is a Makefile target in Anthropic's archived Long-Horizon Coding Agent Demo. It calls `update-agent-runtime` with the full list of environment variables, replacing what the AgentCore runtime had. A variable added to the `launch` target but left out of `update-runtime-env` therefore disappears silently on the next update. The onboarding guide names this as the root cause of issues #5 through #13, in which `CLAUDE_CODE_USE_BEDROCK=1` was wiped repeatedly, and tells developers to always keep both targets in sync.